A freelance consultant named Tomás builds Claude integrations for three clients and keeps their API keys in a spreadsheet. After a careless paste, he is no longer sure which row goes with which client, and he has been guessing from the order of old emails.

He can stop guessing by asking the Claude API. Calling `GET /v1/organizations/me`, the Get Current Organization endpoint, with a given key returns details of the organization that the key belongs to. Tomás sets `ANTHROPIC_API_KEY` to one key at a time and runs:

```bash
curl https://api.anthropic.com/v1/organizations/me \
    -H 'anthropic-version: 2026-10-21' \
    -H "Authorization: Bearer $ANTHROPIC_API_KEY"
```

Each response carries the organization's `name`, which he can match to a client by eye, and its `id`, which he records next to the key in his spreadsheet.